The finance manager at a podcast-hosting startup asks why Claude API spending rose last month. Three services call the API, each with its own API key: an episode summarizer, a title suggester and a show-notes writer. The engineer's first idea is to add token logging to all three and total the numbers by hand.

The Developer Console already reports this. Its Usage and Cost tabs, added on June 27, 2024, show API usage and billing broken down by dollar amount, token count, and API key. They are at `console.anthropic.com/settings/usage` and `console.anthropic.com/settings/cost`. Because each service has a separate key, the per-key breakdown shows which service consumed the tokens and dollars. Since December 4, 2024, both pages have also offered grouping by API key.